A nonprofit's grant-drafting assistant runs on Claude, and its director has a fixed budget for improving it. The volunteer developer proposes five rounds of hill-climbing, where each round changes the app and reruns the eval, and has quoted a price for five runs from memory.

That quote misses the baseline run and rests on a guess. The total loop cost covers the baseline plus every planned round:

```
(N + 1) × R × $X
```

N is the number of rounds, R is the number of reps (repeat passes over the cases), and $X is the cost of one pass at one rep. $X must come from real usage numbers. If a measured pass costs $4, five rounds at three reps come to (5 + 1) × 3 × $4 = $72. The developer presents the total and asks what spend the director accepts, which becomes the ceiling.